**`client.messages.create` in the Claude Cookbook PDF notebook**

`client.messages.create` is the Anthropic Python SDK call that the Claude Cookbook PDF notebook uses to send its PDF and prompt to the Claude API. The call takes three arguments there: `model=MODEL_NAME`, where `MODEL_NAME` is `"claude-sonnet-5-5"`; `max_tokens=4096`; and `messages=messages`, the list holding the user message with the PDF document block and the text prompt. `client` is an `Anthropic()` instance.

```python
response = client.messages.create(model=MODEL_NAME, max_tokens=4096, messages=messages)
```